**An admin removed a project's tag last week. Why does the report still show the old value, plus a second row for that same project?**

The tag value changed inside your report's range. When a project's tag value is set, changed, or removed during the range, the Usage and Cost Analytics API (beta) lists the project in more than one row under the same ID, and each value that has usage or cost gets its own row. In your case, one row carries the old value and the other has no value, because the project had no value for the tag when that later usage occurred. This is expected. Seeing the same project ID with different tag values is the sign of this cause.